Staying under 300 create requests and 1,200 read requests per minute satisfies the endpoint caps of Claude Managed Agents, a beta feature, but those caps are only part of what constrains an organization. A team that is estimating capacity has two further things to check, both set at the organization level: its spend limits and its usage-tier rate limits.